**Q: We can't use the customer-inquiry-intake skill in Claude for Manufacturing until IT hooks up our ERP, correct?**

No, the skill requires no connector. It runs on a pasted email or an uploaded PDF.

Connections add more inputs when they exist. The skill can read Microsoft 365 mail, attachments and document libraries, and it can read the ERP, either Oracle NetSuite or Infor M3, for closed-work-order actual cost and quote history. There is one limit: Infor M3 gives no prior quotes. A plant on Infor M3 gets prior quotes for similar parts from documents only, while a NetSuite plant can draw on both Microsoft 365 documents and NetSuite quote history.